**How do I add a service to Claude Tag so that its credential never shows up in other Slack channels, not even briefly?**

Skip the **Claude's connectors** tab for a service's first credential, because that one applies in all of Slack once saved. One alternative is to add the credential in a bundle (a group of access items) whose **Where it applies** list holds only the target channel. Another is to work from the channel's page: under **Claude's access**, click **Add** and select **Connector**. On the dialog's **Connectors** tab, select the service under **Connect new** and click **Continue**. The credential you enter in the connect form is added to that channel only. Keep the channel private, since access on a public channel can carry over to public code channels started from it.